**Budget headroom for `max_budget_usd` / `maxBudgetUsd`**

`max_budget_usd` (Python) / `maxBudgetUsd` (TypeScript) is not an exact ceiling in the Claude Agent SDK. Claude Code compares spend with the cap after model responses arrive, because each response's cost comes from the token usage that the API returns with it. The response that reaches the cap still completes and counts toward `total_cost_usd`. Spend can therefore pass the cap by up to that one response's cost, plus anything that still-running subagents spend before they stop. Leave headroom for this when setting the cap.